Priyanka, an engineering manager, is skimming Anthropic's on-call repository on GitHub and opens a chat log in which someone resolves an alert on 2026-07-02. She wonders whether she can cite it in a team presentation as a real outage.

She can't. The file, `test-fixtures/corpus/threads/INC-2035.md` in anthropics/oncall-kit, is a test fixture, meaning made-up sample data. Its title says so:

```
# INC-2035 — 2026-07-02 (FICTIONAL — test fixture)
```

The thread follows the shape of an incident from start to finish. An alerts-bot message reports `runner-orphans` firing, and Mel Ortiz investigates, names the root cause as "orphaned agents accumulating", records the fix as "reaped; teardown fix" and resolves it at +13m with metrics back to baseline. Mel Ortiz, the date and those details are all invented and describe no real incident. Priyanka can show the thread only as a fictional example.